To identify a valuation's critical value drivers, a user provides a base case model, sets the ranges of the variables to test and names the key metrics to track. Testing the impact of key assumptions then yields a tornado chart ranking the key drivers, tables of value ranges, a break-even analysis and charts of relationships. An example request is "Create sensitivity analysis showing impact of growth rate and WACC on valuation", where WACC is the weighted average cost of capital. This is the sensitivity analysis capability of `creating-financial-models`, a custom Claude skill in Anthropic's claude-cookbooks repository.